# Briefing for Finance Teams: Month End with Payhawk in Claude

**Subject.** The Payhawk plugin for Claude and what it offers a finance team.

**Background.** Payhawk calls itself an AI-native spend management platform, one that orchestrates global money across Cards, Expenses, Travel, Accounts Payable and Procurement. By its account, it supplies a global money account on top of a company's ERP (enterprise resource planning system), paired with agents that enforce rules, policies and budgets on every payment.

**Closing the month.** Payhawk's listing says finance teams can close the month "without hopping between screens." The plugin helps locate:

- close blockers, the issues that hold up the close
- items that have not been coded or not been exported
- exports that failed
- documents that are missing

Finance staff can also review expenses and recode them through the plugin.

**Ongoing work.** Beyond the close, the team can manage suppliers and purchase orders from Claude. It can keep watch on budgets, on balances and on payments that are coming up.

**Tool names to recognize.** Alongside its expense, approval and card tools, the plugin lists `budgets`, `get_fund_account`, `get_fx_rate`, `get_invoice_inbox` and `get_merchant`. It also lists `execute_payql_query_async` and `get_payql_catalog`, the pair `draft_playbook` and `get_playbook`, the tool `dispatch_widget_action`, and two status tools named `get_job_status` and `get_agent_job_status`.